# Three scope families for Zoom telephony and audio: Number Management, PAC and Phone

The Zoom plugin for Claude, kept under `partner-built/zoom-plugin` in the GitHub repository anthropics/knowledge-work-plugins, helps plan, build and debug Zoom integrations. Its file `skills/oauth/references/classic-scopes.md` catalogues Zoom's classic OAuth scopes, the named permissions a Zoom app can be granted. An entry usually gives the scope name, a one-line description and the APIs associated with it. Three neighboring families show how much these entries differ in size.

| Family | Scope | Description | Associated APIs |
|---|---|---|---|
| NumberManagement | `number_management_numbers:write:master` | Manage sub account's phone number detail in "Number Management". | None listed |
| PAC | `pac:master` | None given | List a user's PAC accounts |
| PAC | `pac:read` | View your audio conference info | List a user's PAC accounts |
| PAC | `pac:read:admin` | View all users' audio conference info | List a user's PAC accounts |
| Phone | `phone:master` | View and manage all sub accounts' Zoom Phone information | A long list of Zoom Phone APIs |

The Number Management entry is a description alone: an app holding it can manage a sub account's phone number detail, and no API names are attached.

All three PAC scopes point to the same single API. The two read scopes differ in whose audio conference information they describe, the user's own for `pac:read` and all users' for `pac:read:admin`.

At the other extreme is `phone:master`. Its API list mixes read operations, such as "List phone users" and "Get phone account settings", with write operations, such as "Update phone account settings" and "Delete a device". That mix matches its description, which grants both viewing and managing across all sub accounts.